A payroll run of 15 or 20 pay slips can be dragged into the Qonto app and prepared as a single "bulk transfer," which the customer reviews one final time before anything is sent. A CSV file of clients can be dropped in the same way, and an invoice is drafted for each. Behind both flows, a request is passed to a specialized agent scoped to that task, which carries it through end to end. Anthropic's case study identifies the Claude-powered component doing this routing as Qonto's operator agent.